**The floor layout contract in claude-for-manufacturing**

Anthropic's claude-for-manufacturing plugin uses handoff contracts, files that define the shape one skill emits and another consumes. The floor layout contract, `floor-layout.md`, is at contract version 2 and defines how a plant's floor layout is stored. The same skill sits on both sides of it. `daily-production-report` emits the layout at step 9a, in an attended setup turn only, and consumes it at step 9a on every later run to draw the floor view. The contract belongs to chain 3, where the morning report inside the pulse reads the same profile.

The purpose is to make the upload a one-time event. A plant manager gives Claude the floor plan once. From then on, each report, even in a new task, places every machine's figures at the spot where the machine sits, and nobody uploads the plan again.

Storage follows from that goal. The layout is kept inside the plant profile, with one section per site. It travels with the profile on the plant setup page, which every skill brings in with `plant_setup.py find`. What is kept is the information read from the drawing; the drawing itself is never stored.

Within the profile, the layout has a fixed address: a `### Floor layout - <site>` section of the `## Plant context` block, placed after the profile's other sections. A site named Fairview therefore gets this heading:

```
### Floor layout - Fairview
```

The plant setup page accepts a floor layout because the layout contains no rate value and no email address.